Every draft that Amara gets from writing tools sounds like a corporate brochure. She sells handmade ceramics, writes in a dry and friendly way, and ends up rewriting each social media post from scratch so that it sounds like her.

Claude suits this problem because it is designed to be steerable and collaborative, which means that it takes direction on personality, tone and behavior. Amara can tell Claude how she wants to sound, for example "dry, warm, short sentences, no sales talk," then read the draft and ask for changes. She and Claude iterate together on structure and clarity until her own voice comes through. The same back-and-forth works for her professional emails to shops and for complex reports, such as a yearly summary for her business partner.